Making Claude Opus 5.6 answer as a Python coding assistant takes one sentence that describes the role, passed alongside the conversation. In the Anthropic Python SDK, the user's question goes in `messages` and the answer comes back in `message.content`:

```python
import anthropic

client = anthropic.Anthropic()

role = "You are a helpful coding assistant specializing in Python."
question = "How do I sort a list of dictionaries by key?"

message = client.messages.create(
    model="claude-opus-5-6",
    max_tokens=1024,
    system=role,
    messages=[{"role": "user", "content": question}],
)
print(message.content)
```

The role sentence sits outside the `messages` list. The argument that receives it is `system`.